# Branching on `recommended_model` in Python

A support tool calls `claude-fable-5` with `fallbacks` set, using server-side fallback (beta header `server-side-fallback-2026-07-01`, in beta on the Claude API and on Claude Models on Google Cloud (Anthropic managed)). The feature retries a refused request on another model, yet some refusals are returned with no retry. In those cases the body is the previous model's refusal, and the remaining entries in `fallbacks` stay unused. This function labels such a response from its parsed JSON:

```python
def label_refusal(response: dict) -> str:
    recommended = response["stop_details"]["recommended_model"]
    if recommended is not None:
        return f"fallback model busy: {recommended}"
    return "no model recommended"
```

**First branch.** A model ID points to a fallback model that was rate limited or overloaded, and the ID is that model's own.

**Second branch.** The value `null`, which Python parses as `None`, is shared by five causes, so the field alone can't tell them apart:

1. The workspace has a rate limit of 0 that blocks the fallback model.
2. The category of the refusal is excluded.
3. Default routing offers no model for that category.
4. The response was streaming and a tool-use block was still open.
5. The thing that was declined was a compaction summary.

Note the difference between the two rate-limit cases. Ordinary rate limiting names the model, whereas a workspace limit of 0 yields `null`.

**What the function doesn't cover.** If the request is on a message thread, the API might skip a fallback model, so a listed model isn't guaranteed to run there. Requests that use structured outputs or strict tool use have further cases in which a refusal stands without another attempt.